**`CLAUDE_CODE_IDE_SKIP_VALID_CHECK`**

`CLAUDE_CODE_IDE_SKIP_VALID_CHECK` is a Claude Code environment variable for IDE connection trouble. Set to `1`, it makes Claude Code skip the validation of IDE lockfile entries during connection. The case it is meant for is specific: auto-connect fails to find your IDE despite the IDE running. Set it before you launch `claude`.

```bash
export CLAUDE_CODE_IDE_SKIP_VALID_CHECK=1
claude
```